**Q: Surely code comments are just style nits in the Anthropic C# SDK's reviews?**

Two kinds of comment are treated as more than nits. REVIEW.md in anthropics/anthropic-sdk-csharp puts them on the list of issues that reviewers report as Important, as well as functional bugs. One is a comment that restates the code. The other is a comment that runs past three lines on a symbol that is not public. The three-line limit is tied to non-public symbols, while the rule against restating the code carries no such condition.